Before her agency commits to a vendor, a consultant wants to see whether Claude can answer questions through the vendor's social-media scheduling server. The server demands an OAuth login, and writing sign-in code for a one-hour trial seems wasteful.

The MCP inspector covers this. It can guide a developer through obtaining an access token for testing purposes. With Node.js installed on the machine, she starts it from a terminal:

```bash
npx @modelcontextprotocol/inspector
```

After its OAuth flow finishes, she copies the `access_token` value and pastes it into `authorization_token` in the server's `mcp_servers` entry. That entry belongs to the MCP connector, the beta Messages API feature that reaches remote Model Context Protocol (MCP) servers directly. The inspector route is meant for testing. If the agency ships the integration, its own code completes the OAuth flow before each API call needs the token and refreshes it as required.